**Q: Syntax for listing several tools in a Claude Code slash command's `allowed-tools`?**

The `allowed-tools` frontmatter field, which restricts or specifies the tools a slash command can use, takes either a string or an array of strings. The frontmatter reference in Anthropic's plugin-dev plugin shows three forms.

One tool:

```yaml
allowed-tools: Read
```

Several tools as a comma-separated string:

```yaml
allowed-tools: Read, Write, Edit
```

Several tools as a YAML array, one item per line:

```yaml
allowed-tools:
  - Read
  - Write
  - Bash(git:*)
```

For more than one tool, either the second or the third form applies. The array example also shows that an entry can be a filtered Bash pattern: `Bash(git:*)` allows only git commands.